A `404` on a Slack channel or workspace ID that used to work in the Claude Tag API can mean that the ID has changed. Two events cause such a change, and nothing else does: the channel or workspace was removed and then set up anew, or a person repeated a channel's setup in claude.ai with read-only mode off and its record was replaced. The affected identifiers are the `slch_` ID for channels and the `slws_` ID for workspaces. This API is in beta and limited to Claude Enterprise organizations.